While building a recipe-scaling app, a developer runs dozens of test sessions in which an agent reads ingredient files. He wonders whether the conversations disappear once a run ends or whether he has cleanup to do.

In Claude Managed Agents (beta, header `managed-agents-2026-04-01`), a session is a stateful resource: it is stored rather than discarded after a response. A session's transcript persists until the developer deletes it, so his test transcripts remain until he removes them.

The platform's zero data retention (ZDR) status for the feature reflects this. Claude Managed Agents is not eligible for ZDR, with a single exception: self-hosted Managed Agents under Legacy ZDR. A developer outside that arrangement should treat transcripts as retained and make deleting them a deliberate step in the app or the test scripts.